**When a consented participant turns out to be ineligible**

Some people sign consent and then fail to meet the eligibility criteria. A protocol drafted by Claude records that such cases are logged with the reason, reported in study records and to the IRB (institutional review board), and it says if and when the person may be screened again. The name for such a participant is a screen failure, and the topic occupies Section 5.4 under the clinical-trial-protocol skill in Anthropic's GitHub repository anthropics/healthcare.